**In my Agent Skill, SKILL.md links to advanced.md, which links to details.md. Claude seems to miss things in details.md. I assumed it reads any linked file in full. Is that wrong?**

That assumption doesn't hold for nested references. Your Skill has this chain:

```markdown
# SKILL.md
See [advanced.md](advanced.md)...

# advanced.md
See [details.md](details.md)...

# details.md
Here's the actual information...
```

When one referenced file points to another, Claude might read the second file only in part. It might preview the content with a command such as `head -100` instead of reading the whole file, which leaves it with incomplete information. Because `details.md` is reachable only through `advanced.md`, it is exposed to this problem. Link it directly from `SKILL.md` so that the reference is one level deep.